Baseline numbers for a homework-help tutor looked sound weeks ago, so the team stopped inspecting them and now forwards each new row of results as soon as it appears. In round five, the tool-call column came out blank and nobody noticed before the review meeting.

The claude-api skill's `/claude-api hillclimb` loop repeats its Step 0.5 spot-checks, a prerequisite before the loop starts, on every new round's row. The row is examined in the status table at the top of `narrative.md` and, when the full viewer `build-report.mjs` is in use, in the Summary tab of `report.html`. Every metric and performance column must be present, plausible and consistent with that round's change. A blank column fails the first test. Only after the row passes is anyone pointed at it, because a missing or implausible value is a runner bug and not a result.